**Is Claude Haiku 4.5 the only model that forgets previous turns' reasoning? We have some older deployments too.**

It has company among older models. By default, Claude Haiku 4.5 keeps only the thinking from the turn in progress. Claude Sonnet 4.5, Claude Opus 4.1, Claude Opus 4 and Claude Sonnet 4 behave the same way on platforms that still serve them.

The family name doesn't predict this, so check the version. Claude Haiku 5.5 keeps thinking from all earlier turns, as do Claude Sonnet 4.6 and Claude Opus 4.5. On the models that keep only the current turn, earlier thinking blocks are stripped once you send a user message that isn't a tool result. Thinking block clearing can change the default.